# Proposal review: "Block tools that change after approval"

A contributor drafts a Model Context Protocol (MCP) proposal with three parts: detect when an approved server's tools change, add a new trust annotation to tools, and stop calls to changed tools at runtime. A reviewer familiar with the charter of the MCP Security Interest Group (Security IG) comments on where each part belongs.

**On framing.** "Place the draft in the Security IG's threat model. The group maintains a shared, layered picture of MCP attack surfaces so that proposals have a common reference. Its layers are admission and identity, caller governance, runtime behavior, interception and enforcement, and auditability."

**On detecting change.** "This part fits the Security IG. Changes to tools, schemas or behavior after a server's approval are what it calls runtime drift and post-admission change. The draft assumes that every change is a security event, but the group treats that as a question: a change might instead be versioning or a trigger for re-approval."

**On the new annotation.** "The tool annotation model is owned by the Tool Annotations Interest Group. The Security IG contributes security requirements as input and does not design the model. Look at SEP-1913, the proposal on trust and sensitivity annotations, since that subject spans both groups."

**On blocking calls.** "Bring in the Interceptors Working Group. Runtime security decisions that surface in the Security IG have interceptors as their primary enforcement point, which is why the two groups are related."